**Choosing prompts to test a workshop agent**

Trying out an agent in anthropics/agent-sdk-workshop involves more than its standard job. An author documenting the agent writes one prompt for the default task and a second that varies it so that a different path gets tested. Two more cover opposite ends of difficulty: one expected to be easy and one expected to be hard. These four kinds of input make up the "Good test prompts" list in the repository's agent README template.